`AskUserQuestion` is the tool that the `quickdesign` skill tells Claude to call at choice gates, the points where the user must pick among options. Examples are the model picker, transition style, resolution, and approving, regenerating or cancelling a Nano Banana image edit. Claude passes a structured option list instead of asking in free-form prose, and it places its own recommendation first, marked `(Recommended)`.